The personal preferences of an organization's members can be listed through the Claude Compliance API, with the caveat that the endpoint for doing so is in beta. A client names the organization with `{org_uuid}` and makes a GET request to the `user_preferences` path beneath it:

```
GET /v1/compliance/organizations/{org_uuid}/user_preferences
```